Training for a long charity ride, Deon keeps a spreadsheet of rides, steps, and morning pulse readings copied off his watch. He wants one assistant to look across all of it.

With his permission, Claude for Android can read these from Health Connect, Android's central platform for health and fitness data:

- **Activity metrics:** steps, distance, floors climbed, active calories, and exercise duration
- **Workouts:** type (running, cycling, strength training, and so on), duration, distance, heart rate data, and calories burned
- **Vitals:** heart rate, resting heart rate, heart rate variability (HRV), blood pressure, respiratory rate, and blood oxygen

Deon can ask, "What's my average resting heart rate, and how has it changed recently?"

Health features are in beta on Pro, Max, and Ultra plans only, need Android 14 or later, and are limited to US users. For medical guidance he should consult a licensed professional.